**My agent went quiet mid-task: how do I tell whether it declined?**

*First project with Managed Agents (beta)! Sometimes the session just goes idle with the job half done. Could that be a safety block, and how would I know?*

It could. When a turn is refused in Managed Agents, that turn ends and the session becomes idle, which the session's event stream reports with a `session.status_idle` event.

Inspect two fields on that event: `stop_details.type` and `stop_reason.type`. If either one equals `"refusal"`, handle the turn as refused. They don't have to agree. A refused turn can report `stop_reason.type` as `"end_turn"`, and it can also arrive with `stop_details` set to `null`, so read both fields and guard against the `null` before you access `stop_details.type`.